**Q: I'm new to this plugin. Since report-pack uses two skills, I figure I'll get one message with my report and a second one with the business snapshot?**

You get a single message. The report-pack skill in Anthropic's Small Business plugin tells Claude to deliver the report pack and the business pulse together, never as two messages, and sums up the rule as "One briefing, one read." The pack is your custom recurring report from the `report-builder` skill, and the pulse is the context snapshot from the `business-pulse` skill. The order is fixed: the pack summary comes first, then the pulse in two or three lines, then the workbook. Sent apart, they would be two things to read.